Before putting a private Model Context Protocol (MCP) server behind a claude.ai connector, check that the cluster or host is allowed to connect out to Anthropic. The link starts inside your network: a client container connects outward, holds the connection open, and receives Claude's encrypted requests over it. Outbound connectivity is therefore a requirement of the set of containers that provides this link, which is called the MCP tunnel stack for Claude Enterprise.